**Zip in the Claude Marketplace**

Zip is one of the plugins listed in the Claude Marketplace, at claude.com/marketplace/plugins/zip. The listing describes Zip as "the AI for Procurement platform." Procurement is the work a company does to buy goods and services, and the plugin lets a user look up the records of that work directly from Claude: purchase requests, approvals, vendors, purchase orders and invoices held in Zip. The listing page carries an "Add to Claude" link.

The plugin connects Claude to the user's Zip account so that procurement questions can be answered in plain language. Two conditions define that connection. The answers draw on the user's own data, and they are produced with the user's own Zip permissions.

One group of capabilities concerns requests in progress. A purchase request is an employee's ask to buy something, and it may need approval from others. Through the Zip plugin, a Claude user can check the status of purchase requests, see who has approved them, and see what is still pending. A user who is an approver can also review their own pending approvals.

Another group concerns the structure behind those requests. Claude can search the catalog and browse company settings in Zip, including departments, locations, GL (general ledger) accounts and categories. It can also inspect workflow configurations and intake forms, which show how requests are routed. The two groups answer neighboring questions: a status check tells the user where a request stands, and an inspection of the workflow configuration or intake form shows the routing that requests follow.